**`claude/diff` in Claude Approvals**

`claude/diff` is one of the two prebuilt classifiers that come with Claude Approvals, alongside `claude/code_review`. A classifier answers a question about a pull request, and this one reports how much the pull request changed since an approval or an earlier answer. It gives one of three answers: `trivial`, `same_intent`, or `different`. You read `claude/diff` in a condition under `reuse`, the part of a policy that says what continues to count after a push. Claude Approvals is in public beta for organizations on Team and Enterprise plans.